The MCP Tasks and Events Working Group has the `io.modelcontextprotocol/tasks` extension in its scope. Tasks is the Model Context Protocol's foundation for durable asynchronous execution, and the group works to stabilize the extension and promote it into the core MCP protocol. That work includes three activities: collecting implementation feedback, resolving ambiguities, and evaluating proposed changes to the Tasks lifecycle.